"Prepare and plan from your calendar" is a use case that Claude Academy lists for Claude in Chrome, with a time of 10 minutes. It covers using Claude in Chrome to prepare and plan based on a person's calendar. The entry belongs to the group headed "More ways to use Claude" at academy.claude.com/use-cases.